**Attention and Claude, Stage by Stage**

Anthropic's case study on Attention describes these stages without calendar dates.

**Stage 1: The goal.** Attention set out to automate the administrative layer of sales, which includes CRM (customer relationship management) updates, follow-up emails and notes logged after calls. Its platform of AI agents was meant to go past transcription and take action. Claude, used through the Claude Platform, became the product's reasoning engine.

**Stage 2: Integration.** The team brought in three Claude models, Haiku, Sonnet and Opus (versions unstated), and matched each task to a model according to its complexity and latency requirements. Claude was integrated into the core scoring pipeline in under two weeks.

**Stage 3: A shift in engineering work.** Attention's engineers said they spent significantly less time writing code to clean up AI outputs and more time building new features. They credited Claude's steerability and its handling of complex instructions.

**Stage 4: Accumulated volume.** By the time of the case study, Attention estimated that it had automated more than 1.6 million hours of admin work. It put the amount at about 20 minutes of admin for each client interaction.

**Stage 5: Work in progress.** Attention was expanding into a new generation of autonomous agents that go beyond analysis and actively participate in workflows. Three activities were named: proactively scheduling meetings, researching prospects before calls, and helping reps practice objection handling through AI-powered role-play. Stewart White, VP of Growth at Attention, described the relationship this way: "We view Anthropic as a core infrastructure partner in our mission to automate the sales stack."